**`inferenceModelPricingMultiplier` in Claude Desktop on 3P**

`inferenceModelPricingMultiplier`, shown in the app as "Price multiplier", is a numeric managed-configuration key for Claude Desktop on 3P (third-party), available since version 1.37937.0. It accepts a value between 0 and 1 and scales every estimated cost on the Usage page. A value of 0.85 means 85% of the price. The app ignores the key while `inferenceModelPricingEnabled`, which displays the estimate, is off.

```json
{
  "inferenceModelPricingEnabled": true,
  "inferenceModelPricingMultiplier": 0.85
}
```